**Returning a tool's output to Claude**

Asked "What's the S&P 500 at today?" in a Claude Messages API request that defines a `get_stock_price` client tool, the model might respond with this call:

```json
[
  {
    "type": "tool_use",
    "id": "toolu_01D7FLrfh4GYq7yT1ULFeyMV",
    "name": "get_stock_price",
    "input": { "ticker": "^GSPC" }
  }
]
```

Your code runs the lookup with `{"ticker": "^GSPC"}` and sends the value back in a later message whose role is `user`:

```json
[
  {
    "type": "tool_result",
    "tool_use_id": "toolu_01D7FLrfh4GYq7yT1ULFeyMV",
    "content": "259.75 USD"
  }
]
```

What ties the answer to the call is the shared identifier: the `id` on the `tool_use` block is copied into the `tool_use_id` field of the `tool_result` block.